**An ID that starts with `svac_`**

The identifier `svac_01SDCCSbTxrXDpWc1phhtcfK`, with its `svac_` prefix, belongs to a sample service account in the Claude API. That sample has the `type` value `"service_account"`, holds the `organization_role` `"admin"`, and goes by the `name` `"ci-deploy-bot"`. It is the item shown in the `data` array of the example response for List Service Accounts, the beta organization API endpoint at `GET /v1/organizations/service_accounts`.